The following command adds an MCP (Model Context Protocol) server to Claude Code:

```bash
claude mcp add documents uv run main.py
```

The word `documents` is the name given to the server, and any other name could take its place. The words `uv run main.py` are read together as one argument, the command that starts the server. The result is a server named "documents" that is launched with `uv run main.py`.